**Q: How do I decide who or what scores the outputs when I test Claude models on my prompt?**

Pick the quickest method that is also reliable and scales. That is the rule Claude Academy's Introduction to Evals course gives for an eval, a test that models take, and it applies to three grading options.

Code-based grading checks for an exact match or a key phrase, and it is the quickest and most reliable. An LLM judge, a second model that decides whether an answer is right, suits answers that can be worded in several valid ways. Human grading offers the best quality but is slow and costly, so it comes last. You make the choice field by field, which means one eval can use more than one method.